**"Configuration sync issue" banner (Claude Desktop, third-party deployments)**

The "Configuration sync issue" banner was improved in Claude Desktop v4.29.0 (2026-10-27) for a fetched configuration that has no connection settings Claude can use. It began telling people to contact their administrator and gained "Copy report for IT". In the same release for third-party deployments, Chat, Cowork and Code sessions were changed to no longer start while Claude's provider connection settings are missing, invalid or not yet fetched from the organization's server. Claude says so at once.